**Worked example: re-transcribing Zoom recordings with Scribe**

A developer has a set of existing Zoom recordings and wants them transcribed with the developer's own transcript settings. The Scribe Transcription Pipeline use case in the partner-built Zoom plugin for Claude (GitHub repository anthropics/knowledge-work-plugins) calls this variant Zoom recording re-transcription. It has two parts: use the Zoom REST API to download or export the recording files, then feed those files into Zoom AI Services Scribe.

**Picking the skills.** The use case chains three of the plugin's skills. The `scribe` skill is primary. The `rest-api` skill is an optional storage or download source, and the developer draws on it here because the recordings must be downloaded or exported first. The `webhooks` skill is also optional and provides webhook hardening.

**Getting the files.** Using the Zoom REST API, the developer downloads or exports the recording files. They now exist as files, which is where the minimal Scribe flow begins: its input is a file or a storage prefix.

**Running the Scribe flow.** From that input, the developer works through the remaining steps in order. First comes generating a Build JWT, the credential this flow uses. Next the developer chooses between fast mode and batch mode and submits the Scribe request. Scribe returns transcript JSON or batch job state, and the developer finishes by persisting the transcript output.